# How to extend automatic deletion to SSH and WSL Code sessions in Claude Desktop on 3P

Claude Desktop on third-party (3P) deletes idle Code sessions after the number of days in `codeSessionRetentionDays`. Sessions that run on an SSH host or in WSL (Windows Subsystem for Linux) are left out unless an administrator opts them in.

1. **Update every device first.** The opt-in key, `codeSessionRetentionIncludeSshAndWsl`, needs Claude Desktop 18.19841.0 or later. A version that doesn't recognize the key can turn off other settings. On a Linux device, such a version can also leave automatic deletion of idle sessions off.
2. **Expect deletions to start quickly.** An SSH or WSL session becomes due once it has been idle for the retention period plus 7 days. Sessions that have already been idle that long are deleted at the app's first pass after the key arrives, possibly within minutes. Pinning doesn't protect a session. Users see no warning or notice, and the app can't restore what it deletes.
3. **Add the key.** Set `codeSessionRetentionIncludeSshAndWsl` to `true` in the same configuration source that holds `codeSessionRetentionDays`.
4. **To stop later,** remove the key or set it to `false`.

The deletion removes the session and the app's copy of its conversation on the user's device. It removes no file on the SSH host or inside the WSL distribution: project files, worktrees, and Claude Code's own transcripts all remain, and by default Claude Code keeps those transcripts at any age. A WSL distribution is itself on the user's device, so the conversation of a deleted WSL session is still on that device, in the transcript.